`max_tokens` on the advisor tool (`advisor_20260301`) in Claude Platform's beta Messages API bounds the advisor's total output for each call. The total counts thinking and text together. The field is optional, and its minimum value is 1024. It sits inside the tool definition, apart from the request's top-level `max_tokens` body parameter. `MODEL_ID` stands in for a model identifier here.

```json
{
  "type": "advisor_20260301",
  "name": "advisor",
  "model": "MODEL_ID",
  "max_tokens": 2048
}
```